# Design Note: What the email-agent UI State Design Aims For

The UI State and Components Specification is a design document for the email-agent demo in the `anthropics/claude-agent-sdk-demos` repository. It covers two jobs, managing persistent UI state and rendering custom components, and it keeps them apart. Updating state falls to actions and listeners. Visualizing state falls to components.

Six goals shape the design:

| Goal | Meaning |
|---|---|
| Separation of concerns | Actions and listeners manipulate data, and components handle presentation |
| Persistence | UI state survives from one session to the next |
| Reusability | Several components can show one state in different ways |
| Real-time | Updates reach all connected clients immediately |
| Type safety | TypeScript is supported in full, with generics and schemas |
| Extensibility | Users can easily create custom state types and components |

The definition of a component reflects the first goal. A component is a React component on the frontend, authored as a TypeScript/React file, and its responsibilities concern display and input. It declares the UI state it depends on, it specifies how to render that state, and it can offer interactive elements. Those elements trigger actions, so a button click can hand work to an action while the rendering code stays focused on presentation.

Reusability builds on that split. Because the data lives apart from any one view, a chart, a table and a timeline can all read a single state and present it three ways. Someone who already tracks expenses and wants a table beside an existing chart needs another component that depends on the same state. Someone who wants to track a different kind of data, such as packages, needs a new state type.